**`Anthropic\Aws\Client` (beta)**

`Anthropic\Aws\Client` gives the Anthropic PHP SDK access to Claude Platform on AWS, and it is available in beta. The workspace can be supplied in either of two ways. One is the named constructor argument `workspaceId`:

```php
// $workspaceId holds your workspace ID
$client = new Anthropic\Aws\Client(workspaceId: $workspaceId);
```

The other is the environment variable `ANTHROPIC_AWS_WORKSPACE_ID`. The class requires the `aws/aws-sdk-php` package as a soft dependency.